Whether to include `version` in a Claude Managed Agents (beta) agent update depends on the kind of caller. The field holds the version last read, and the update applies only if the agent is still there; otherwise the result is a 409 error. Supplying it is the recommended default for interactive callers. Omitting it, which makes the update unconditional, fits a declarative apply loop in which the loop owns the agent. A CI job syncing checked-in agent definitions is an example of such a loop.